Knowing when a gap inventory is finished takes a fixed list to check it against. In Anthropic's Claude Code Migration Kit, the inventory, a table of places where the target language requires something the old language left implicit, counts as complete only once each listed site has its own row. Claude is instructed to produce that list first, using grep and scripts instead of its own judgment, and to save it to a file with a count. The gap inventory prompt calls this first pass the sweep.